**Who gave the Claude Code update talk at Anthropic's San Francisco conference, and when was it?**

Dickson Tsai of Anthropic presented it. The session was titled "What's new in Claude Code" and took place on May 6, 2026, in the 10:30AM to 11:00AM slot at Code w/ Claude 2026 San Francisco, Anthropic's developer conference. Anthropic billed the talk as "A twenty-minute summary of what's new in Claude Code: what shipped, why we built it, and how to get started." By that description, Tsai's session had three parts to its subject: the things that had shipped in Claude Code, Anthropic's reasons for building them, and how a developer could begin using them.